An on-call engineer gets a screenshot from a colleague whose Claude Code cloud session shows `The server has refused to renew this session's access to the model`. Every turn in that session now fails, and she wants to know what is happening on the company's runner, part of a self-hosted environment (public beta on Team and Enterprise plans).

The session's short-lived `CLAUDE_CODE_OAUTH_TOKEN` has expired, and the runner has received HTTP 400 in answer to its requests for a new one. Its log contains `the server has refused to renew the inference_token`.

The runner keeps requesting a token for as long as the session's process runs, with two possible outcomes:

- A request succeeds, and the session shows `The server renewed this session's access to the model`.
- Turns keep failing, the process eventually exits, and the session shows a failure such as `The session process exited with code 1`.